A safety coordinator worries that a lockout notice could end up buried under production tables where nobody scrolls, and that a stoppage with an unclear safety status could be counted like any other.

The Today panel of the morning-plant-pulse dashboard, part of Anthropic's Claude for Manufacturing plugin, handles both worries by placement. The compute engine's `safety:` lines (`lockout` in `compute-engine.md`) come first, followed by any safety-flagged diagnosis records. These sit above everything else, even the freshness banner that reports missing or stale exports.

Next comes a block titled "Blocked — safety status unknown", shown when such records exist. Each of these records is held out of both downtime rankings (by minutes and by frequency), out of the totals and out of the pricing. The block lists each one with its asset, its start time and the reason.